**Who picks the model when a legacy call moves to Messages**

Moving a legacy call to the Messages API involves a required edit and an open choice. The edit is forced, because version 1.x of the `anthropic` Python SDK breaks the old completions surface of 0.x. The choice is the model for each ported call, which the project owner makes and the upgrade report records. Claude API code in need of this port is recognizable by three names:

```python
completions.create   # port to the Messages API
HUMAN_PROMPT         # breaks on 1.x
AI_PROMPT            # breaks on 1.x
```